To find out which security controls an organization has and what result each one currently shows, the Claude Compliance API offers a single retrieval call. The caller places the organization's identifier in the path and sends a `GET` request. This view of controls and results is called the organization's security posture, and the endpoint that returns it is:

```
GET /v1/compliance/organizations/{organization_id}/security_posture
```